**Q: Rolling out the Legal Builder Hub across a law firm. What allowlist configuration is recommended?**

For enterprise or firm deployments, the README of the Legal Builder Hub plugin (in Anthropic's claude-for-legal repository) advises two steps in `allowlist.yaml`, the admin-controlled file that declares what community skills may use. First, set the mode:

```yaml
mode: restrictive
```

Second, populate the `registries`, `publishers`, and `connectors` lists. In restrictive mode, the installer refuses to fetch, analyze, or install anything from an unlisted source. The default mode, `permissive`, only warns on off-list items. The per-install file is `~/.claude/plugins/config/claude-for-legal/legal-builder-hub/allowlist.yaml`, and the schema is documented in `skills/skill-installer/references/allowlist.md`.